**Q: What happens if the research-start skill doesn't know whether a statute even exists in my state?**

It is supposed to tell you so. The research-start skill, part of the legal-clinic plugin in Anthropic's claude-for-legal repository, builds research roadmaps for law school clinic students, and its rule is that "Uncertainty is stated, not hidden." Whenever Claude is unsure whether a statute, case area or other lead is relevant or current, the skill instructs it to add an `[UNCERTAIN: ...]` flag. The skill's own example fits your situation closely:

```
[UNCERTAIN: whether [State] has a specific statute on this vs. common-law
doctrine only — the search will tell you]
```

The roadmap also has an "Uncertainty flags" section for every place where it is genuinely unsure.